To decide whether a tax-season bookkeeping job is still busy, a developer polls every AI worker and combines the answers in a hand-written function. It reports "finished" too early whenever all workers happen to be between tasks.

Claude Managed Agents (beta, header `managed-agents-2026-04-01`) does this aggregation in the session's `status` field (`Status` in the C# and Go SDKs). Each agent in a multiagent session works in its own session thread, and `status` combines them: if at least one thread is `running`, the session is `running`. A running workflow run can also keep the session `running` while none of its threads is working, which is the gap that a per-thread check misses.

The session is `idle` when no thread is working and a thread waits on your client. An `idle` session can thus mean that the bookkeeping app owes a response.